**Federated Python client built. Do I now hand the access token to `messages.create`?**

*First time using Workload Identity Federation with Claude on AWS, and I'm unsure what the actual request looks like.*

No token argument appears in the call. The federation details live on the client in `WorkloadIdentityCredentials`, and the request names a model, a token limit and the messages:

```python
import os

import anthropic
import boto3
from anthropic import WorkloadIdentityCredentials


def get_sts_web_identity_token() -> str:
    sts = boto3.client("sts", region_name="us-east-1")
    resp = sts.get_web_identity_token(
        Audience=["https://api.anthropic.com"],
        SigningAlgorithm="RS256",
        DurationSeconds=300,
    )
    return resp["WebIdentityToken"]


client = anthropic.Anthropic(
    credentials=WorkloadIdentityCredentials(
        identity_token_provider=get_sts_web_identity_token,
        federation_rule_id=os.environ["ANTHROPIC_FEDERATION_RULE_ID"],
        organization_id=os.environ["ANTHROPIC_ORGANIZATION_ID"],
        service_account_id=os.environ["ANTHROPIC_SERVICE_ACCOUNT_ID"],
        workspace_id=os.environ.get("ANTHROPIC_WORKSPACE_ID"),
    ),
)

message = client.messages.create(
    model="claude-opus-5-6",
    max_tokens=1024,
    messages=[{"role": "user", "content": "Hello from AWS"}],
)
print(next(block.text for block in message.content if block.type == "text"))
```

The last line goes through the blocks in `message.content`, takes the first one whose `type` is `"text"`, and prints its text.